**About six cents to rewrite a 101,000-token prompt**

Rewriting an entire cached conversation after a system prompt edit came to $0.063 USD. Keeping the system prompt cached and rewriting the rest, after a top-level effort change, came to $0.052 USD, against $0.005 USD for a full cache read. These are prompt-side costs for a single Messages API request to Claude Haiku 5.5, recorded by Anthropic in October 2026. Since the prompts held about 101,000 tokens, above the 100,000 mark, they were billed at that model's long context prices.